**Q: How does an MCP server kick off third-party OAuth? What does it send the client?**

It sends a URL mode elicitation request. Under the Model Context Protocol 2026-07-28 specification, elicitation lets a server request something from the user through the client, and URL mode directs the user to an external URL. The request carries a URL that can start the authorization flow. Alongside it, the server may include `requestState`, an optional value that encodes information about the elicitation request and the user if the server needs that.

Servers MUST NOT use a mode that the client doesn't support, so check the capabilities that the client declares on each request:

```json
{
  "_meta": {
    "io.modelcontextprotocol/clientCapabilities": {
      "elicitation": {
        "form": {},
        "url": {}
      }
    }
  }
}
```